There is no need to unlink a customer or create a new user profile when migrating them from the deprecated `org:billing_attribution` scope, and you shouldn't unlink them first. With Linked billing on Claude Platform (beta), you keep the profile they already have and route them through the same approval flow used for the original link, now asking for `billing:attribution offline_access`. The term for this is "approve again", and it is distinct from "link again", which follows a separate procedure.